**GSE110004**

GSE110004 is the GEO accession that the nextflow-development skill's GEO/SRA reference (bio-research plugin, anthropics/knowledge-work-plugins) gives as its example of a SuperSeries, meaning a GEO series that contains multiple SubSeries. It links to BioProject PRJNA432544. The same accession, described as yeast RNA-seq, also appears in the reference's complete worked example of downloading data and running nf-core/rnaseq.